List User Profiles is a beta endpoint of the Claude API, called as `GET /v1/user_profiles`. It returns the user profiles that belong to your organization. When a request carries no sorting parameters, the most recently created profiles come first, because the endpoint sorts on `created_at` in descending order by default. All of its query parameters are optional, so a bare GET request already produces the first page of the listing.